**Before I ship, I'd like my deploy script to confirm that the Claude model we configured is one our org is allowed to call. Is there an endpoint for that?**

Yes. The Claude API lists the models available to your organization at this endpoint:

```
GET /v1/models
```

Have the script make that call and check that your configured model ID appears in the results. The same call is the tool to reach for when a live request fails with a 404 `not_found_error` about a model. That 404 looks identical whether the ID doesn't exist or your organization simply can't use it, so the error alone won't settle the question. The list from `GET /v1/models` shows what your organization can use, and you can pick a working ID from it.